**Q: When Claude answers questions about a PDF on Amazon Bedrock, is there a way to have it point to where in the document the answer came from?**

Yes, the feature you want is called citations. Claude's PDF processing on Amazon Bedrock can be combined with citations, which allow Claude to reference specific parts of the document in its responses. PDF support on its own lets Claude read the file, summarize it, and answer questions about it. Adding citations ties those responses to particular places in the PDF.

The combination is particularly useful for three kinds of workflow: research, document analysis, and content extraction. A researcher asking about a multi-page article, for example, can get an answer that refers to specific parts of that article.